**Branding the words as well as the look**

Writing that is formal but approachable, free of jargon, in the active voice and centered on solutions and benefits is summed up in four labels: professional, clear, active and positive. Ready-made openers like "Our commitment to innovation..." and closers like "Together, we achieve excellence." go with them, written for the fictional Acme Corporation. Both the tone rules and the phrases are part of `applying-brand-guidelines`, an example skill in Anthropic's claude-cookbooks repository.